The weekly menu planner of a catering company stopped after its allergen-lookup helper agent was archived. The developer edited the main agent to use a new helper and is about to switch the job back on. One step is missing.

The planner is a Claude Managed Agents scheduled deployment (beta header `managed-agents-2026-04-01`). Its archived subagent caused a failed run with `agent_archived_error` and a pause. A deployment keeps its agent version even when the agent changes, so it still points at the version with the old helper. Recovery goes in this order:

1. Update the agent to remove or replace the subagent.
2. Update the deployment, passing the same agent ID in `agent`, which moves it to the agent's latest version.
3. Unpause with `client.beta.deployments.unpause(id)` in the Python SDK, or `POST /v1/deployments/{deployment_id}/unpause`.